**Two signs that it's time to ask for help**

First sign: an organization that the company needs is never offered for linking. Second sign: the prompts say nothing about why. When both show up while a Claude Platform company is setting up Enterprise Frontier Safeguards (EFS), which is in beta, in the Verification Portal, the next move is a message to Anthropic support, reachable through support.claude.com/en/articles/9015913-how-to-get-support.